Read past the words `the CA that you supply is not usable` when setup for a Claude Enterprise MCP tunnel logs them, because the remainder of the message states which requirement your certificate authority (CA) misses. Meeting that requirement may take a new CA. In that case, if no install uses the refused CA, have an Owner revoke it before you add the new one, since the tunnel has room for only two CAs.